Keeping a transcript off the disk takes a different control depending on how you run Claude Code. In a program built on the TypeScript Agent SDK, set the `persistSession` option to `false`. On the command line, in a session started with `-p`, add the `--no-session-persistence` flag. The reason to do so is that transcripts are not encrypted at rest. Both controls share one limit, which is that certain session files still get written, including debug logs whenever debug logging is enabled.